**Pairing session: balancing cost and quality in a C# app built on the Claude API**

Two developers are tuning a trip-planning feature that calls Claude through Anthropic's C# SDK.

**Noor:** We need a way to trade cost against answer quality. What does the SDK offer?

**Teo:** Two settings that are meant to be combined: adaptive thinking and an effort level. Both go in the `MessageCreateParams` initializer:

```csharp
Thinking = new ThinkingConfigAdaptive(),
OutputConfig = new OutputConfig { Effort = Effort.Medium },
```

**Noor:** I looked for `Effort` directly on the request and found nothing.

**Teo:** It isn't there. `Thinking` is a property of the request, but effort lives inside `OutputConfig`. You choose among `Effort.Low`, `Effort.Medium`, `Effort.High` and `Effort.Max`.

**Noor:** I saw `ApiEnum<string, Effort>` on that property. Do I have to construct one around the value?

**Teo:** No. That type converts implicitly from the enum, so `Effort = Effort.High` is assigned as written.

**Noor:** I'd also like to know how large our input is before we send it.

**Teo:** Call `client.Messages.CountTokens`. You pass a `MessageCountTokensParams` holding the model and the messages, and a `MessageTokensCount` comes back:

```csharp
MessageTokensCount result = await client.Messages.CountTokens(new MessageCountTokensParams {
    Model = "claude-opus-5-6",
    Messages = [new UserMessageParam { Content = "Plan three days in Lisbon" }],
});
long tokens = result.InputTokens;
```

**Noor:** So the number is `InputTokens`, and I should store it in a `long`.

**Teo:** Right, that is its type.